**Q: What does my MCP server get back from a sampling request when the model decides to call a tool instead of answering?**

The client's result to your `sampling/createMessage` request has `role: "assistant"`, a `content` array of `tool_use` blocks, the `model` name and `stopReason: "toolUse"`. A `tool_use` block holds `type`, `id`, `name` and `input`:

```json
{
  "role": "assistant",
  "content": [
    {
      "type": "tool_use",
      "id": "call_abc123",
      "name": "get_weather",
      "input": { "city": "Paris" }
    }
  ],
  "model": "claude-3-sonnet-20240307",
  "stopReason": "toolUse"
}
```

`name` says which tool the LLM wants and `input` carries the arguments. In Model Context Protocol version `2026-07-28`, this result arrives inside `inputResponses` on the client's retried request. That version also deprecates sampling, and existing implementations SHOULD migrate to integrating directly with LLM provider APIs.